**My big refactor got no classifier answer from Claude Approvals**

*I opened a huge refactoring pull request, and under Classifier results it says a run had more to read than one run can handle. I figured I'd just raise `time` or `cost`. Is that the fix?*

The fix for this reason is a smaller pull request. In Claude Approvals, the GitHub pull request check that reports who still has to approve, a classifier gives no answer when a run has more to read than a single run can handle, and a large diff is one example. Raising a `time` or `cost` that is under its maximum is the remedy for a different reason, a run that reached its budget. **Classifier results** in Claude's comment on the pull request tells you which reason applies.